Agents in Anthropic's claude-for-legal repository ship two ways, as a Claude Code plugin and as a Claude Managed Agent template. For regulatory monitoring, the plugin side is regulatory-legal, which contains the `reg-change-monitor` agent for Claude Code along with the skills `reg-feed-watcher` and `policy-diff`. Teams that would rather create the agent through `POST /v1/agents` use the cookbook built on that same shared material, which lives in the directory named `reg-monitor`.